**Q: We've been building on Atlassian Forge for a while, and now the team wants a connector for Rovo. Is there a Claude plugin that touches that, and which parts of Rovo does it address?**

There is: Atlassian Forge Skills, a plugin in the Claude marketplace that bundles Forge-focused skills with Forge MCP configuration. One of the tasks its listing names is building Teamwork Graph connectors. Those connectors are for two Rovo products, Rovo Search and Rovo Chat. If the connector your team has in mind is a Teamwork Graph connector for either of those, it falls within what the plugin says it supports.